**List of routes for Claude Tag Bundle domains?**

*Need CRUD routes for domain entries. Is update a PATCH?*

Updating uses `POST`. In the Claude Tag API (beta, Claude Enterprise organizations only), each domain route is appended to this base URL:

```
https://api.anthropic.com/v1/organizations/claude_tag/bundles/{bundle_id}
```

| Request | Result |
| --- | --- |
| `POST /domains` | Adds an entry and returns it |
| `GET /domains` | Returns the Bundle's entries as a paginated list |
| `GET /domains/{domain_id}` | Returns a single entry |
| `POST /domains/{domain_id}` | Updates the entry and returns it |
| `DELETE /domains/{domain_id}` | Deletes the entry and returns its ID in `bundle_domain_id` |

Adding and updating share a verb and differ only in whether the URL ends with a `domain_id`. Send an Enterprise Admin API key and the Claude Tag API headers with each call.